Reading whole code files and complicated pull request diffs, then offering detailed suggestions and architectural insights, became possible for two Bito tools because of Claude's extended context window, according to Bito CEO Amar Goel. The two tools were the AI Code Review Agent and the Wingman coding agent. Goel further attributed the smooth integration of Claude into Bito Wingman to the well-structured API and documentation that Anthropic provides.